**Decision guide: does a task call for Browser Use?**

The Claude plugin marketplace carries a plugin named Browser Use, which gives Claude a real browser to work in. Three questions help match a task to what its listing (claude.com/marketplace/plugins/browser-use) describes.

**1. Is a website or web app involved?**
This is the listing's test. It recommends the plugin whenever a task involves either one. A job with no site and no web app in it lies outside that stated purpose.

**2. Does the work resemble one of the listed uses?**
The listing names six, paired here with illustrative requests:

| Use named in the listing | Example request |
|---|---|
| Browsing | Visit a site and read its pages |
| Scraping and data extraction | Collect the entries from a table on a page |
| Filling forms | Enter details into a sign-up form |
| Testing sites | Check that a site's pages behave as expected |
| Taking screenshots | Capture how a page looks |
| Automating web workflows | Carry out a series of steps in a web app |

A single request can span several rows. Checking a sign-up page, for instance, could combine testing a site, filling a form and taking a screenshot.

**3. Which browser will Claude use?**
Browser Use offers a choice of two. Claude can be given the user's own Chrome, or it can be given a Browser Use Cloud browser. The listing presents its six uses after naming both browsers and does not assign particular uses to one or the other.